**Claude Code v2.1.345: test one runner first**

Claude Code v2.1.345 and later versions call for a trial before a self-hosted runner fleet is updated. Update a single runner in a test environment, then confirm that a session on it can commit, push, and resume. Next, make whichever preparation changes match your setup, such as those for root certificates, hooks, or wrapper scripts. Update the remaining runners only after that. Runners are the processes that execute cloud sessions inside your network in self-hosted environments, a public beta on Team and Enterprise plans.